The 3-statement-model skill in Anthropic's anthropics/financial-services repository gives Claude four column checks to run on a financial model template before populating it. Claude confirms that line item labels sit in the leftmost column and verifies that historical years come before projection years. It then notes the visual border that separates historical periods from projected periods, and it checks that the order of columns is consistent across all tabs of the workbook.